Does your agent keep the output that comes back from its tool calls? Answer that question during an upgrade to Claude Opus 5.6 if the agent relies on context editing, because that feature is what makes the check apply. It concerns Messages API agents running today on Claude Sonnet 5 or Sonnet 5.5, or on Claude Opus 4.1, 4.5, 4.6, 4.7, 4.8, 5 or 5.5. Agents built with Claude Managed Agents have their own steps for moving to a new model.